`/v1/environments` is one of three endpoints to which the data handling terms of Claude Managed Agents (beta) apply. The other two are `/v1/agents` and `/v1/sessions`. All three are not eligible for HIPAA. They are also not eligible for zero data retention (ZDR), with an exception made only for self-hosted Managed Agents under Legacy ZDR.